**Fundraise Up for Donors plugin: which tools does it expose?**

Its listing in the Claude marketplace shows seven tools for the plugin, which connects an AI assistant to nonprofits on the Fundraise Up platform. Three have names that refer to organizations and campaigns: `get_organizations`, `get_campaigns` and `search_campaigns_by_intent`. The other four have names that refer to a donation session: `create_donation_session`, `update_donation_session`, `confirm_donation_session` and `get_donation_session_status`. Anthropic notes on the same listing that it does not control which tools developers make available and cannot verify that they won't change.